Six weeks after rolling out packaged API rules for the coding agent, Yuki, who owns the standard, still sees reviewers flagging the same violations. She wants to know what to track and what the flags mean.

Anthropic's AI-native SDLC playbook gives two measures for skills, the SKILL.md instructions Claude applies while writing code. The leading indicator is the time between the policy owner approving a policy change and the updated skill being merged, read from the PR on the skill folder. The lagging indicator is the count of PR review findings citing the policy, which should drop towards zero once the skill is applying the policy during coding.

Yuki's findings have not dropped, and the playbook names two explanations: the skill is not triggering, or its wording has drifted away from the official policy.